Reveal Tunnel Token is an endpoint of the Claude Admin API, called as `POST /v1/organizations/tunnels/{tunnel_id}/reveal_token`. Given the ID of an MCP tunnel in the path, it returns that tunnel's current connection token. The endpoint is deprecated: Anthropic will remove it once a migration window ends. Its successor is `/v1/tunnels` on the Claude API, which is where new integrations should be built.